When a diagram streams into the body of Claude's reply, occupying the place where written explanation would have gone, and the chat simply continues below it, Claude has not created a full artifact. What the user is seeing is an inline visual, something Claude builds as part of an answer to the question at hand.